A fitness-coaching app wants to count how often members' chats actually get condensed. Its first attempt flags any response that has `usage.iterations`, and it flags every single turn.

Once the beta header `compact-2026-01-12` for threshold compaction is enabled on the Claude Messages API, all responses carry `usage.iterations`, whether or not anything was summarized. The real signal is an entry whose `type` is `compaction`. It shows up only if that particular request triggered a new compaction.

Later turns that merely send an earlier `compaction` block (the summary) back have no such entry. Re-applying the block adds no compaction cost, and on those turns the top-level `usage.input_tokens` and `usage.output_tokens` are accurate. On a turn with a new compaction they exclude it, so sum the array there.